**I want a record of what we send to Claude through Amazon Bedrock and what comes back. But wouldn't switching on Bedrock's logging let Anthropic or Amazon read it all?**

It wouldn't. Amazon Bedrock offers an invocation logging service, which records the prompts and completions tied to your usage, meaning the input you send to Claude and the output it returns. Enabling that service grants neither AWS nor Anthropic any access to your content. For requests to Claude on the `bedrock-runtime` endpoint, it gives you the record you described. Setup details are in the AWS guide at https://docs.aws.amazon.com/bedrock/latest/userguide/model-invocation-logging.html.